You've upgraded self-hosted Claude Managed Agents on Kubernetes or Docker Compose, and either the server never comes up or your test session's agent fails to run the command you asked for. Look for the cause and try to fix it before doing anything else. If no fix turns up, roll back the upgrade, keeping in mind that this might mean restoring the pre-upgrade database backup and giving up later writes. The order is troubleshoot first, roll back as the fallback.